**`terraform plan` on my new Claude Tag workspace resource warns that it will clear settings but won't say which values. How do I see what I'd lose?**

Import the workspace before applying. The plan only warns; it doesn't list the stored values. Importing the workspace or channel first lets you see them and keep them.

Take the warning seriously. With the Anthropic Terraform provider, a workspace resource's first apply always clears any of `enabled`, `instructions`, `model`, `environment_id` and `guest_policy` that `settings` leaves out. A channel resource's first apply does the same if the channel is already set up in Claude Tag. Cleared values can't be recovered. The Claude Tag API is in beta and limited to Claude Enterprise organizations.